**What's the deck-refresh skill for? I came across it in Anthropic's financial-services repo.**

Deck-refresh is a skill in the pitch-agent plugin of Anthropic's anthropics/financial-services GitHub repository. It updates an existing presentation with new numbers without rebuilding it, covering quarterly refreshes, earnings updates, comp rolls and rebased market data. Its description says to use it when someone asks to "update the deck with Q4 numbers", "refresh the comps", "roll this forward", "swap in the new earnings" or "change all the $485M to $512M". More generally, it fits any request to swap figures across a deck that already exists. Only the values are meant to change, and the deck's formatting stays as it was.